**Surely an extra beta header is harmless?**

*My habit with beta APIs is to send every header I might need on every request. For Claude Managed Agents that would be two values. Any reason not to, including on memory store calls?*

Memory store calls are exactly where that habit fails. A Managed Agents memory store request that sends both `managed-agents-2026-04-01` and `agent-memory-2026-07-22` returns a 400 error. The second value replaces the first on memory store endpoints, so `managed-agents-2026-04-01` must stay off those requests.

This can happen through the Anthropic SDK too. It already sets `agent-memory-2026-07-22` on `client.beta.memory_stores.*` calls, so adding `managed-agents-2026-04-01` yourself produces the rejected pair. Attaching a memory store to a session is different: that is a session call, and it still uses `managed-agents-2026-04-01`.